A technical lead, Ingrid, keeps getting the same question from her team: where do I look for working code, and where do I look when something breaks? She wants a short map to pin in the team channel.

Her team builds on the Zoom Windows Meeting SDK and reads the `zoom-meeting-sdk-windows` skill from the partner-built Zoom plugin (GitHub repository anthropics/knowledge-work-plugins). The skill sorts its documents by purpose into four folders:

```
meeting-sdk/windows/
├── concepts/          # Core architectural patterns
├── examples/          # Complete working code
├── troubleshooting/   # Problem solving guides
└── references/        # Reference documentation
```

A teammate who wants to understand how features work opens `concepts/sdk-architecture-pattern.md`. One who needs sample code tries `examples/chat.md` or `examples/authentication-pattern.md`. Broken builds and silent callbacks belong in `troubleshooting/`, and the lists of required virtual methods are in `references/interface-methods.md`. `SKILL.md`, at the top level, is the overview and navigation guide.